In a Claude API request, `fallbacks` is the field for server-side fallback, the form of fallback in which the request itself asks for another model to take over after a refusal. The field has rules of its own. Among them is the way the settings of each attempt resolve, which determines what settings a given attempt uses. Claude Platform collects these rules in its Server-side fallback requests reference.